**Okay, maybe a naive question. With no live connection in a Claude batch, who actually runs the server tools? I pictured having to orchestrate the tool calls on my side after downloading results.**

The batch worker runs them. For a request in Claude's Message Batches API that uses server tools (web search, web fetch, code execution, MCP connectors, advisor, or tool search), the worker executes the server-side agentic loop, and it is the very loop that the synchronous Messages API uses.

What differs is how far a turn can go: lacking an open connection to maintain, the batch loop can run more iterations before returning `stop_reason: "pause_turn"`. Your side steps in when a result does pause, by submitting the paused assistant content in a follow-up request.